Halfway through setting up her development environment, a technical writer named Ingrid gets stuck. She wants to improve the explanations in a Claude Cookbooks notebook, but she cannot tell whether her problem is a known one or whom to ask about it.

Under "Getting Help", the contributing guide of the anthropics/claude-cookbooks repository points contributors to two places:

- GitHub Issues, at https://github.com/anthropics/claude-cookbooks/issues
- the Anthropic Discord, at https://www.anthropic.com/discord

Ingrid can read through the existing issues to see whether someone has described the same trouble, open one of her own, or bring the question to the Discord. One kind of problem goes elsewhere: the guide asks that security issues be reported privately to security@anthropic.com.